# Design note: what a collector alert on Claude Desktop policy status can and can't show

**Goal.** Notify administrators when Claude Code managed settings on a device replace the organization's Claude Desktop policy and drop a limit.

**Signal.** The alert matches the event `desktop_local_policy_check_failed` where `service.name` is `claude-desktop`. Claude Desktop delivers it only when `otlpEndpoint` is set, and setting `otlpDesktopLogLevel` to `off` stops it.

**Frequency.** Claude Desktop sends the event when it first finds a limit missing, once for Code sessions and once for sessions in the Claude tab. It sends another if other limits are missing later, if a limit is missing after Claude Desktop restarts, or if a limit is missing after the check had passed. The event count therefore does not measure the number of affected sessions.

**The meaning of silence.** An absent event is not proof that the whole policy is in force. Two different situations produce no event on a working collector:

* Claude Code doesn't apply the values that Claude Desktop sent, but the managed settings it applies instead hold every limit from the policy. Claude Desktop then issues no message, warning, or event.
* Claude Code applies at least one of the sent values. That passes the check even when part of the policy is left out.

**Closing an alert.** The collector doesn't show recovery, and `main.log` on the device doesn't either, so the alert can't be resolved from those signals. To close one, the user starts a new session of each type that the warning in `main.log` names and then generates a diagnostic report. An administrator opens `managed-config.txt` in that report and closes the alert when the warning is no longer listed there.